`references/examples-bank.md` is the example bank of launch-your-agent, a Claude Code skill in the GitHub repository anthropics/launch-your-agent that helps technical founders build on Claude Managed Agents (CMA). Collected on 2026-06-14, the file lists official cookbooks to lift config patterns from, real production deployments, and archetypes to offer as opening examples. Under its sourcing rule, everything in §1–§3 traces to an official Anthropic cookbook, docs page, or Claude/Anthropic blog post, while the authors' unvalidated ideas live in §5, the backlog. The file also states: "Live sources win over this file."